**`shopping_agent`, `commerce_common` and the shopping agent's gates**

`shopping_agent` and `commerce_common` are the packages in anthropics/commerce-agents that hold the shopping agent's gates: fencing, provenance, caps and memory validation. The gates are not part of `shopping_agent_runtime`, the package that runs the agent's turn loop on the Messages API. The repository defines each agent once, gates included, and runs it on the Messages API, the Claude Agent SDK and Managed Agents. `docs/safety.md` lists the gates.